**Extending `take_finished` to gather new output**

`take_finished` is where the sample Python async tool loop for the Claude Messages API waits for results and collects them. As written, it deals only with calls that finish. A progress update is a further `running` result that carries new output from an unfinished call, so supporting updates means making `take_finished` handle new output as well and collect it. The function `add_results`, which puts results in `messages`, needs a change too.